Term and survival is one of the checks in the nda-review skill of Anthropic's commercial-legal plugin (claude-for-legal repository). It has three parts: the length of the NDA's initial term, the period after the term during which confidentiality obligations survive, and whether trade secrets are carved out with longer protection. The skill tells Claude to measure each against the team's playbook position in the plugin's CLAUDE.md configuration file, and to ask when the playbook doesn't cover one of the three.